**I'm about to try the eli5 skill from the anthropics/claude-plugins-community repo. I'm guessing it just gives me a few paragraphs of text in simpler vocabulary, right?**

No, the intended output is mostly visual. The eli5 skill asks Claude for an HTML artifact, meaning a piece of output written in HTML, that has big pictures and few words. The instruction in the skill's `SKILL.md` file is a single sentence:

```
Explain like I'm someone who knows nothing about this topic, using a HTML artifact with big pictures and few words.
```

The sentence sets both the audience and the format. The reader is assumed to have no background in the topic, and the explanation is meant to rely on large pictures with little text. The plugin's README describes the result the same way, as an HTML artifact "with big pictures and very few words."